**Q: When Claude calls two tools in one turn, do I send each result back as its own message?**

In the Python conversation loop of the Claude Cookbook recipe "Tool search with embeddings" (November 24, 2025), all results from one Claude turn go back together as one user message. The loop appends a `tool_result` block for each `tool_use` block to a list, then adds that list to the history once:

```python
tool_results.append(
    {
        "type": "tool_result",
        "tool_use_id": tool_use_id,
        "content": mock_result,
    }
)

# after all blocks in response.content are handled
if tool_results:
    messages.append({"role": "user", "content": tool_results})
```

The list can hold both kinds of result. A `tool_search` call gets `tool_reference` content blocks for the matching tools as its `content`, and any other tool gets its executed output, which is mock data in this demo.